**Diagnosing an MCP App download that returns no result**

Sometimes a download request from an MCP App, the interactive UI an MCP server shows in Claude, produces no result object at all, leaving no `isError` value to read. To learn why, the developer catches the error and looks at two things: its message and its `code`. The message may include `Invalid params for ui/download-file` or `Request timed out`, or the code may be `-32601` with `Method not found`. This rejection is how `app.downloadFile` (from `@modelcontextprotocol/ext-apps`, version 1.1.2 or later) signals failures that fall outside the `isError: true` cases.